Tier 6 of the seven-tier access ladder in the `custom-connector` skill, part of Anthropic's Claude for Manufacturing plugin, is screen-level automation (RPA). The ladder ranks the ways to reach a plant system's data, and it lists this rung only for completeness while recommending against it. According to the skill, screen-level automation breaks on any UI change, on any session timeout, and on anything with MFA (multi-factor authentication). The skill adds that the vendor's terms of service frequently prohibit it.